**Q: No downtime cost-per-hour on file. Does morning-plant-pulse fill in an estimate so the losses still get priced?**

It is not told to do that. In the Claude for Manufacturing plugin, the `morning-plant-pulse` skill prices the plant's losses as part of its overnight production report. When the downtime cost-per-hour is not available, the skill instructs Claude to price scrap only and to say that downtime is unpriced. The priced losses for that run therefore cover scrap and leave downtime out, and the report has to state the omission openly. The skill's own wording for this fallback is "Price scrap only, and say downtime is unpriced."